**Q: I searched the TypeScript SDK for `work.poller()` and came up empty. Is claiming work from code Python-only?**

TypeScript has it under a different name. Three SDKs include a poller for claiming self-hosted Claude Managed Agents (beta) work from your own code instead of `ant beta:worker poll --on-work`:

* Python: `work.poller()`
* TypeScript: `new WorkPoller()`
* Go: `environments.NewWorkPoller()`

Each one polls the environment's queue and gives you every session that it claims. Launching the sandbox is up to you. So is forwarding the per-session credential, which arrives in the item's `secret` field (Go: `Secret`). Set it as `ANTHROPIC_WORK_SECRET` in that session's sandbox only, never log it, and keep the environment key on the host.